The `zoom-video-sdk-macos` skill in the Zoom plugin for Claude numbers nine reference files under the heading "Start Here". It opens with `macos.md`, followed by `concepts/lifecycle-workflow.md` and `concepts/architecture.md`. Fourth is `examples/session-join-pattern.md`, and fifth is `scenarios/high-level-scenarios.md`. Three reference files come next: `references/macos-reference-map.md`, `references/environment-variables.md` and `references/versioning-and-compatibility.md`. The ninth and final entry is `troubleshooting/common-issues.md`.